**Q: If Addepar returns nothing for a fund's commitment, I assume the alts brief in Claude for Financial Advisors just shows zero. Correct?**

A: No. The alts-brief skill warns that commitment and unfunded figures may come back empty from Addepar. It tells Claude to take them from another alts platform that returns them, or to mark the cells, rather than report a zero as though the household had no commitment.

Addepar's described strengths lie elsewhere. The skill presents it as showing public and private holdings in one view, with lookthrough into the underlying holdings of private funds. Addepar names the funds it holds, classifies them by strategy and vintage year, and serves as the path for capital calls, cash coverage and reconciliation.